# Memo to product and finance: usage and payment in Linked billing

**Subject:** What the beta feature decides about who is charged

Linked billing is part of Claude Platform OAuth, currently in beta, so its behavior can change. Each Claude API request that we send for a customer answers two separate questions.

**Whose usage is it?** Every customer maps to a user profile. We send the request as our operator service account and put the profile ID in the `anthropic-user-profile-id` header, which the SDK fills in from its user profile parameter. The request then counts toward that profile's usage whether we pay or the customer does.

**Who pays?** That is chosen request by request. One exception applies: if Anthropic has limited our organization to billing customers, we have no option and must bill the customer.

Charging the customer takes the profile that holds their connection in that header, the `user-profiles-billing-2026-10-01` beta header, and this `billing_policy` value in the body:

```json
{"type": "billing_policy", "bill_to": "user_profile"}
```

**For finance.** A request sent this way is charged to the customer or refused. It does not end up on our bill. The exposure runs between customers: naming another linked customer's profile charges that customer, with no error.

**For product.** Customers will see refusals when they can't pay, so we need wording for these codes:

| Code | Meaning |
| --- | --- |
| `linked_organization_spend_limit_reached` | Their cap for our app is reached, their organization's monthly spend limit is reached, or no credit on the account can pay |
| `user_profile_not_billable` | Possibly an organization that can't be billed, such as one without billing set up |